"Both 5.6 models should behave the same for billing" is the assumption in a planning note for a wedding-planning assistant on Microsoft Foundry (hosted on Azure). The developer caches long vendor lists and wants discounted retries when a refused request goes to another model.

The discount is fallback credit, a Messages API beta in which the retry sends the token returned with the refusal and is billed as if the conversation had been on the new model from the start. On Microsoft Foundry (hosted on Azure), a shared version number doesn't mean shared support: Claude Sonnet 5.6 is listed for fallback credit, and Claude Opus 5.6 is not. The Opus models on that list are Claude Opus 5.5 and Claude Opus 5, and Claude Sonnet 5.5 completes it.

Claude Opus 5.6 is listed on Microsoft Foundry (hosted on Anthropic). Either offering accepts the `fallback-credit-2026-07-01` beta header.